**Q: As admin for Claude Desktop on third-party (3P), I want people to approve every site before Claude in Chrome works on it. How do I enforce that, and does it cost me anything?**

A: Remove the modes that skip the question. On the **Capabilities** page, turn off **Allow Auto mode** and turn on **Disable bypass permissions mode**. Make the same two changes in any permission policy that sets them. Outside **Auto mode** and bypass permissions mode, Claude asks the user to approve each site it uses through Claude in Chrome, Anthropic's browser extension.

There is a trade-off: with those settings, the safety classifier no longer reviews Claude's actions on a site.